# Worked example: from metadata to a hash comparison in the Claude Compliance API

An engineer holds the ID of a file referenced in a Claude chat message and wants to see what the file is before downloading it. The Get file metadata endpoint suits this, because it returns a description without the file content.

```bash
curl https://api.anthropic.com/v1/compliance/apps/chats/files/$CLAUDE_FILE_ID \
    -H 'anthropic-version: 2026-10-21' \
    -H "Authorization: Bearer $ANTHROPIC_COMPLIANCE_API_KEY"
```

The request sets the `anthropic-version` string header to `2026-10-21` and authenticates with a bearer token. The endpoint also accepts an `x-api-key` string header, which is optional and unused here. Part of the 200 response reads:

```json
{
  "id": "claude_file_xyz789",
  "filename": "quarterly_report.pdf",
  "mime_type": "application/pdf",
  "size_bytes": 1048576,
  "md5": "5d41402abc4b2a76b9719d911017c592"
}
```

The file is a PDF of 1048576 bytes, and the engineer decides to fetch it. The bytes come from the sibling `/content` endpoint, whose response carries a `Content-MD5` header. That header is base64 per RFC 1864 and covers the exact bytes served, while the `md5` field above is hex. A few lines of Python put them in the same form, with `content_md5` holding the header's value:

```python
import base64

header_hex = base64.b64decode(content_md5).hex()
same = header_hex == "5d41402abc4b2a76b9719d911017c592"
```

If `same` is false, the engineer relies on the `Content-MD5` header, since it is authoritative whenever it disagrees with the `md5` field.